File paths are not the only way to write approval rules for pull requests in Anthropic's Claude Ship: teams can define their own classifiers too. The same policy can insist on a person for sensitive code, fix the number of people each change needs, and decide whether the author counts. These options belong to the policies used by Claude Approvals, a Claude Ship agent in beta.